**Last I checked, Claude Code's sandbox didn't hide any credentials unless I listed them myself. Still true?**

Not for Claude Code v2.1.341 or later. From that version, Bash sandboxing (the operating-system limits placed on shell commands that Claude runs) hides a default list of credential locations, such as `~/.aws` and `~/.gnupg`, from sandboxed commands. This applies on macOS, Linux, and WSL2, and it includes sandboxed commands on self-hosted runners. One exception matters: some Claude Desktop sessions leave these locations readable. The list also affects sandboxed commands only, so Claude's Read tool, unsandboxed retries, and other things running outside the sandbox can still read those locations.